**`output_behavior` on dream creation in the Anthropic Java SDK**

`output_behavior` is a setting used when creating a dream, part of the dreaming feature that the Anthropic Java SDK first supported in version 2.49.0 (2026-07-16). It chooses between two outcomes: creating a new memory store, or updating the input memory store in place. Version 2.54.0 (2026-08-13) added it.